Live status for a Claude Managed Agent can be shown at close-out only when `my-agent/.env` contains an `ANTHROPIC_API_KEY`. If the key is absent, Claude continues in describe-only mode and says in one sentence that live status needs it. A missing `./my-agent/` folder is treated differently: Claude reports the absence, stops, and sends the founder to `/launch-your-agent`, the skill that creates the folder. These are the dependency rules of the `wrap-up` skill in the GitHub repository anthropics/launch-your-agent.